**Pre-launch checklist for a Claude API agent with async tools**

An async tool's result may reach the conversation much later than its call, which gives injected text more opportunity to pose as that result. Confirm each item before the agent handles deploys, refunds or payments.

**Risky calls**

- [ ] Each risky call is refused until the application's records show that its approval or check passed.
- [ ] Only the approver or the checking system writes to those records. Claude's messages and text forwarded by tools have no way to fill them.
- [ ] Payees, addresses and URLs are either looked up from an ID or checked against a list that the application maintains. None is used straight from Claude's call.

**Tool output**

- [ ] All output is handled as untrusted: a call's first result, its late results (those delivered later in the conversation), and whatever other tools return while a call is running.
- [ ] Output travels in `tool_result` blocks. It isn't copied into the `system` prompt or into plain user `text` blocks.
- [ ] Third-party text has `<` replaced with `&lt;` and `>` replaced with `&gt;` before it goes into a result. The exception is text that Claude has to see exactly, such as source code that it edits.

**Messages with the `user` role**

- [ ] A message containing nothing but late results, sent after Claude ended its turn, is not recorded as user approval for a risky call in the next response. The user never wrote it.
- [ ] Outside text that the application relays carries a statement of its origin, added by code.
- [ ] Relayed outside text is never sent as a `user` message by itself.